**Registering a workload across a whole cluster**

Pods that call the Claude API with SPIRE-issued identities may run on any node of a Kubernetes cluster. If their registration entry (the mapping from selectors to a SPIFFE ID) is parented to one node's auto-generated agent ID, it applies on that node alone. Matching on all nodes requires a different parent: set the entry's `parentID` to a node alias, the approach that the SPIRE Kubernetes quickstart takes.